**Why does ai-inventory stamp "verify" on its classifications, and what does classifying produce?**

In Anthropic's claude-for-legal repository, the ai-inventory skill's classification walk-through produces four fields: `role`, `role_basis`, `tier` and `tier_basis`. Both basis fields are tagged `[verify against current AI Act text]`. The skill says the tag is not hedging. Its stated reason is that the article mapping is complex and the EU AI Act is still phasing in, and the lawyer owns verification. The walk-through opens with the role step, which asks "Who does what to this system?" Claude then writes the role and records `role_basis` in one sentence.